An amateur football league has an agent that posts match results on its website through a browser and updates a desktop spreadsheet on screen. After the developer asked for schema-checked arguments on every entry in the tools list, the Claude API began refusing the requests.

The cause is an exception in strict tool use, the feature that makes tool inputs follow a JSON Schema. Two toolset entries don't accept `strict: true`: the computer use entry, `computer_toolset_20260801`, and the browser use entry, `browser_toolset_20260801`. A request that sets the flag on either of them is rejected.

The developer should remove `strict` from those two entries. The flag belongs on the league's own tool definitions, such as a `record_score` function, where it sits beside `name`, `description` and `input_schema`. For such a tool, inputs match the schema when the stop reason is `tool_use`.